**Q: In our Claude for PowerPoint traces, where do I find what the slide workers did?**

Look under the `agent.tool_execution` span of the `delegate_slides` call. In the OpenTelemetry traces that the Claude for M365 add-in sends to your collector, `agent.subagent_stream` records a model call that a tool makes. It is usually a child of the `agent.tool_execution` span of the tool that made the request, and for a PowerPoint slide worker that is the `delegate_slides` span.

A slide worker's own tool call is likewise a child of the `agent.tool_execution` span of its `delegate_slides` call. Because `agent.subagent_stream` carries no `session.id` or user attributes, a filter on those attributes will not match it.